**Which name clashes matter when declaring Claude's browser use tool**

Naming one of your own tools `browser` is not allowed in a Claude API request that includes the browser use tool, and neither is adding a second `browser_toolset_20260801` entry. Reusing a member's name is a different matter and is permitted. The computer toolset and the browser toolset can each have a `screenshot`, and so can a tool you define. To tell the resulting calls apart, look at the `toolset_name` field, whose value is `"browser"` on calls meant for the browser.